**Telling the two comment messages apart by timing**

Two similar messages about an attestation's comment exist on the Security posture page in claude.ai, and their wording or language can vary. Content and timing together identify them. "This control's attestation has a comment that this page no longer shows for your organization" appears only after **Attest** is clicked in the dialog box, with nothing on the attestation beforehand. "This attestation may have a comment that couldn't be loaded." is already present on the attestation and in the dialog box, where **Attest** cannot be clicked.